Saving a person who already has a contact record in Common Room changes that existing record. A user who asks Claude to save such a contact should therefore expect an update to it. This is the claim of the contact-research skill, which is part of the Common Room plugin in the GitHub repository anthropics/knowledge-work-plugins, and the skill names the behavior by saying that contacts upsert.